A language-tutoring app holds many multi-turn chats at once. Its PHP client already retries declined Claude requests on a backup model, and the developer is unsure whether the tracking object for those retries should be built once for the app, once per message or somewhere in between.

The right unit is the conversation. The Anthropic PHP SDK's `RefusalFallbackMiddleware` retries refused `->beta->messages` calls for providers without server-side fallback support. Alongside it, the app creates one `new BetaFallbackState()` per conversation and passes it as `requestOptions: ['fallbackState' => $state]`.

```php
use Anthropic\Lib\Middleware\BetaFallbackState;

$state = new BetaFallbackState(); // one per conversation

$message = $client->beta->messages->create(
    model: $modelId,
    maxTokens: 16000,
    messages: $history,
    requestOptions: ['fallbackState' => $state],
);
```

Later turns of the same chat pass the same `$state`, while another learner's chat gets a new one.